# Design note: trusting the payload, checking it twice

**System:** the Claude Cookbook's scheduled repository reviewer, on the Claude Agent SDK for Python, with the model pinned to `claude-sonnet-5`.

**Decision 1: findings come from the structured reply.** The runner, `run_review`, iterates over `query(prompt=prompt, options=options)` with `async for`. From `AssistantMessage` blocks it prints any text and collects the names of the tools that the agent reaches for. From the final `ResultMessage` it retains `session_id` and `structured_output`. Streamed text is a poor place to look for findings: a structured-output run usually says little, perhaps a line or two ahead of its tool calls, and both recorded cycles streamed tool calls only. The log therefore takes its findings from the payload.

**Decision 2: printed text is bounded.** Each block is capped, and a cut line carries a visible marker. One long reply cannot flood a scheduled log.

**Decision 3: the two fields that drive action get a second check.** Schema validation has already happened when the reply arrives. The code still re-checks `verdict` and `findings` where it uses them, with fixed defaults.

```python
def verdict_of(payload: dict[str, Any]) -> Verdict:
    match payload:
        case {"verdict": str(value)} if value in VERDICT_VALUES:
            return Verdict(value)
        case _:
            return Verdict.CONCERNS
```

`VERDICT_VALUES` holds the verdicts that the reviewer recognizes. Anything else, including an absent field, becomes `concerns`, because that state draws attention. The companion reader `finding_ids` collects ids only from a list. Given any other shape it returns an empty list instead of guessing at part of the answer. Both defaults show up on malformed input:

```python
print("fallbacks:", verdict_of({}), finding_ids({"findings": "not-a-list"}))
# fallbacks: concerns []
```